**Q: My skill doesn't teach Claude anything new. It just makes Claude follow the steps our team uses, in our order. Is there a name for that kind of Agent Skill?**

Anthropic calls it an encoded preference skill. In its March 3, 2026 post on skill-creator, Anthropic said Agent Skills generally fall into two categories. Capability uplift skills help Claude do something the base model can't do or can't do consistently. Encoded preference skills document workflows where Claude can already do each piece, but the skill sequences those pieces according to a team's process. Anthropic gave two examples: a skill that walks through NDA review against set criteria, and one that drafts weekly updates with data from various MCPs.